Schemas can go wrong in two ways on Claude Sonnet 5.6 and Claude Opus 5.6. First, a schema supplied for structured output or for a strict tool is refused with a 400 if it uses a keyword that JSON Schema doesn't define. This property definition is an example, because of `nullable`:

```json
{"type": "string", "nullable": true}
```

Second, the output may never come to match its schema. Amazon Bedrock reports that case as a 400. Elsewhere the status is 200, and the signal is `stop_reason: "schema_enforcement_failed"`.